**Linking tool output to the call that asked for it**

Every tool request from Claude arrives as a `tool_use` block with an `id`, and the client's answer has to point back to that value. The Claude Messages API field for this link is `"tool_use_id"`. The output itself travels in `"content"`, and the block is labeled `"type": "tool_result"`. This Python example answers a block named `tool_call` using a client-side `get_weather` function:

```python
{
    "type": "tool_result",
    "tool_use_id": tool_call.id,
    "content": get_weather(tool_call.input["location"]),
}
```

Those three fields make up the `tool_result` block.